A `train_score` pulled from `summary.json` is the typical content of `variants[].metrics` in the hillclimb state schema (v2), the handoff format for eval reports in the Claude API skill. The field gives a home to numbers that describe a variant as a whole and never appear in any example's `scores`. It is a fallback with one limit: if the same metric does appear per row, the renderer ignores the per-variant value and uses the example results.